A translation tool for comic books has one nightly export job whose Claude calls must pass through a proxy, while its daytime calls need no special networking. The maintainer's workaround is a second `Anthropic(...)` constructor call with every setting copied over.

The Anthropic Python SDK lets a custom HTTP client be set at two levels. The `http_client` constructor argument configures the client when it is created. For customization on a per-request basis, `with_options()` takes the same argument, which suits the nightly job:

```python
from anthropic import Anthropic, DefaultHttpxClient

client = Anthropic()

client.with_options(
    http_client=DefaultHttpxClient(proxy="http://my.test.proxy.example.com")
)
```

At either level the value must be an `httpx2` client, and a client from the separate `httpx` package raises a `TypeError`. `DefaultHttpxClient` preserves the SDK's defaults, such as timeouts and connection limits.